**Address saved, setup unfinished**

The Owner of an agronomy firm's Enterprise plan entered the addresses of the company's package server for Claude Science and told everyone it was ready. An hour later, a field scientist reports that nothing has changed on his laptop.

Saving a package mirror's addresses is only the start. Next, **Use the internet while making files** must be turned on; some accounts call it **Allow network egress**. If allowed sites are set to **None**, the mirror's host has to be added as well. The setting lives in **Settings > Capabilities**, but on Team and Enterprise plans an Owner makes these changes in **Organization settings > Capabilities**. If the mirror needs a login, each person adds their own. The last step is to restart the Claude desktop app on each computer, including the field scientist's laptop.